**Reading a `domain_limit_exceeded` response**

`domain_limit_exceeded` tells the caller that a Claude Tag Bundle is full: it already holds 500 domain entries, the allow and block rules that select requests, and the request to add another was refused with status `400`. The count covers everything in the Bundle, so entries that people added take up room alongside those created by code. This code comes from the Claude Tag API, which is in beta and can be used by Claude Enterprise organizations only.